`/v1/files` is the endpoint of the Files API on Claude Platform, the feature that stores uploaded files for reuse by `file_id`. It is the endpoint to which the Files API's data handling status applies. That status has two parts: `/v1/files` is not eligible for zero data retention (ZDR), and it is not eligible for HIPAA.